Blue marks an input and black marks a formula in a comparable company spreadsheet built under Anthropic's guidance for Claude. The formulas themselves are required to point at cells instead of containing hardcoded values. Both the color convention and the cell-reference rule are items to verify before delivery, and they appear in the output checklist of comps-analysis, the skill in the market-researcher plugin of the anthropics/financial-services repository.